**Briefing: Claude Code and the Microsoft 365 add-ins join the Enterprise Admin Console**

Anthropic's changelog entry of November 20, 2026 announced that the Enterprise Admin Console had added Claude Code and Claude for Excel, PowerPoint, Word, and Outlook, in beta. The console is where some admins already manage Claude Desktop, and those admins can now manage these additional products from the same place. The four Office products are together called the Claude for Microsoft 365 add-ins.

**Who it is for.** The changelog files the release under IT and admins, on the API account type. Console setup for Claude Code and the add-ins is in beta, and it is for organizations that Anthropic has set up on the Enterprise Admin Console.

**What an admin controls.** An admin can turn on sign-in for Claude Code and for the Microsoft 365 add-ins without leaving the console used for Claude Desktop. Signing in to the organization from either product is off until an admin turns it on, so members can't use that sign-in before the admin acts.

**What developers do.** Once sign-in is on, developers sign in to the organization from Claude Code, either in the terminal or in VS Code. Claude Code then takes the settings chosen in the console and applies them as managed settings.